**Command-line lab: building a preview URL for a Claude Managed Agents stream**

This exercise assembles a stream URL that asks for live previews, the `event_start` and `event_delta` events that show an agent's output while the model is still generating.

**Step 1: pick the endpoint.** Two stream endpoints accept the preview parameter:

- the session-level stream, `GET /v1/sessions/{id}/events/stream`
- a single thread's stream, `GET /v1/sessions/{sid}/threads/{tid}/stream`

The thread endpoints are beta-gated and return a 404 without the managed-agents beta header. The choice of endpoint decides what is previewed, because a connection previews only the thread that it reads. The session-level stream covers the primary thread, and previews from a child thread are never cross-posted to it. A subagent's text is watched on that subagent's thread stream.

**Step 2: add `event_deltas[]`.** The query parameter is repeated once for each event type to preview. Only `agent.message` and `agent.thinking` are accepted. Any other value returns a 400, and so does a request carrying more than 100 values. The opt-in belongs to the one connection that sends it.

**Step 3: protect the brackets.** A shell reads bare `[]` as a glob pattern. Either put the URL in quotes or percent-encode the brackets as `%5B%5D`:

```text
/v1/sessions/{id}/events/stream?event_deltas[]=agent.message
/v1/sessions/{id}/events/stream?event_deltas%5B%5D=agent.message
```

The first line needs quotes in a shell. The second line has no brackets left to expand.

**Step 4: compare with the history.** After a turn, request `GET /v1/sessions/{id}/events`. The buffered `agent.message` is listed, while `event_start` and `event_delta` are absent because they exist only on the stream. They are also the only event types whose names depart from the `{domain}.{action}` form.